Printing an answer from Claude Opus 5.6 in a Ruby script involves loading one gem, creating a client, and making a single Messages API call to Claude Platform with the keyword arguments `model`, `max_tokens` and `messages`. The returned object exposes the answer as `message.content`.

```ruby
require "anthropic"

client = Anthropic::Client.new
message = client.messages.create(
  model: Anthropic::Model::CLAUDE_OPUS_5_6,
  max_tokens: 1024,
  messages: [{ role: "user", content: "Describe a sunrise in one line" }]
)
puts(message.content)
```

That gem, named `anthropic`, is the Anthropic Ruby SDK, and `bundle add anthropic` is the command that installs it.